**Meeting minutes: garden supply cooperative, Claude planning session**

*Item 1: a shopping helper for the online store.* The product lead asked whether the team must design the agent from nothing. The engineering lead said it need not, because Anthropic's commerce agent guide offers an open-source blueprint for building shopping agents and merchant agents with Claude. Agreed to start from the blueprint.

*Item 2: whether the blueprint dictates the build path.* A build path is one of the three ways of building with Claude. The engineering lead reported that the blueprint runs on all three: the Messages API, the Claude Agent SDK and Claude Managed Agents. The choice of path therefore remains open.

*Item 3: how to choose the path.* The group framed the decision as one question: how much control does the cooperative want to keep, and how much implementation does it want to offload to Anthropic? The Messages API gives the most control, Claude Managed Agents offloads the most, and the Claude Agent SDK falls between them. The operations lead favored the SDK, since it comes with the agent loop and tool execution already provided while running in a process that the cooperative operates itself. No objection was raised.

*Item 4: help chat for members.* The support lead wants a chatbot that takes context into account when members ask about their orders. The group matched this to Anthropic's customer support agent guide, which covers building intelligent, context-aware chatbots with Claude to enhance customer support interactions.

*Actions.* Engineering will review the commerce blueprint on the Claude Agent SDK. Support and engineering will read the customer support agent guide together.